# Comparison: when growth-pulse shows two numbers and when it picks one

Anthropic's Small Business plugin includes growth-pulse, a skill that has Claude assemble a growth brief (the pulse) from several business systems. Those systems overlap, and the skill handles the overlap differently for advertising results than for revenue.

| | Ad results versus CRM leads | Revenue |
|---|---|---|
| Systems | Ad platforms and the CRM | QuickBooks, Stripe, PayPal, Square, Shopify |
| Problem | Ad platforms report conversions they claim, the CRM reports leads it received, and the two rarely agree | Summing across systems double-counts, sometimes by more than double |
| Rule | Report both and name the gap | Pick one source per pulse and say which |
| Precedence | The flattering number is not to be picked | QuickBooks wins when connected |

The advertising rule is called "attribution honesty," and the skill states that the gap between the two figures is not a bug. Mailchimp's attributed revenue falls under the same rule: it is shown as the email channel's own number and is never folded into one blended figure. On the revenue side, once QuickBooks is connected, processors and storefronts supply only channel and product splits.

The ad platforms also differ in how their data arrives. TikTok Ads has a native connector. Claude first calls `advertiser_info_get` to confirm the account, then `report_integrated_get` at campaign level for the last 7 days and the prior 7, pulling spend, impressions, clicks, results and cost per result. Google Ads is not wired into growth-pulse, because its connector lives on the `ad-manager` skill, so Claude asks the owner for a CSV export.